**Splitting a data job across several Claude requests**

*Step one cleans a CSV, step two charts it, each as its own Claude API call with the code execution tool. How does step two find the cleaned file?*

Reuse the container, the sandbox in which the code ran. Extract `container.id` from the first response and pass it to the subsequent requests. Files are maintained across them, so the cleaned CSV is available for charting. Containers persist for 30 days.

Python variables are also maintained when you use programmatic tool calling, the feature where Claude calls your tools from a script running in the container. If your job doesn't use that feature, have step one save its result as a file.